After a deploy, a real estate listing assistant on `claude-sonnet-5-6` returns replies normally, but each response reports discarded reasoning. The app sends the beta header `thinking-binding-controls-2026-08-01` to the Claude API, so responses carry an `input_transformations` array:

```json
{
  "input_transformations": [
    {
      "type": "thinking_dropped",
      "path": "messages.1.content.0",
      "reason": "prefix_binding_mismatch"
    }
  ]
}
```

The reason `prefix_binding_mismatch` means a thinking block failed preserved thinking's prefix check: the content before it differs from what the block recorded. The first entry's `path` marks how far to search. The developer takes `system`, `tools`, and the `messages` up to that path, and compares them with the conversation as it stood when Claude produced that block.

The number of entries is a clue too. When every thinking block in the history is listed, the comparison should begin with `system` and `tools`, before any message.